Hal, a grants analyst, attaches an Excel workbook to a conversation in Claude Desktop, and Claude can't read it. He has started copying cells into the message box by hand.

In Claude for Government, reading that file depends on **Advanced file analysis in Chat**, a setting under **Product availability** on the admin portal's **Config** page. It is on by default and lets Claude run code in a sandbox for data analysis in Chat. Without it, Claude cannot read Word, Excel, or PowerPoint files that members attach in Chat or keep in a skill.

Hal's administrator should check three settings, because this one only takes effect where **Shell commands** and **Chat in Claude Desktop** are both on. There is one exception: from November 10, 2026, turning it off has no effect for members who have Cowork, the feature for longer tasks, on Claude Desktop 4.29.0 or later.